**The `assertions` array in `evals/evals.json`**

`assertions` is an array of strings added to each test case in an Agent Skill's `evals/evals.json`, next to `id`, `prompt`, `expected_output` and `files`. Each string is one verifiable statement about the output.

```json
{
  "skill_name": "csv-analyzer",
  "evals": [
    {
      "id": 1,
      "prompt": "I have a CSV of monthly sales data in data/sales_2025.csv. Can you find the top 3 months by revenue and make a bar chart?",
      "expected_output": "A bar chart image showing the top 3 months by revenue, with labeled axes and values.",
      "files": ["evals/files/sales_2025.csv"],
      "assertions": [
        "The output includes a bar chart image file",
        "The chart shows exactly 3 months",
        "Both axes are labeled",
        "The chart title or caption mentions revenue"
      ]
    }
  ]
}
```

The file lives inside the skill directory.